**I grab `response.content[0]` to read the query for my search tool. That's always the tool call, right?**

Not reliably. In a Claude Messages API response, the `tool_use` block (the one representing Claude's request to run your tool) isn't always first in `content`. Search for it by type. In the Python SDK, where `response` comes from `client.messages.create` and `search_knowledge_base` is your own function returning `search_result` blocks for Claude to cite:

```python
tool_use = next((block for block in response.content if block.type == "tool_use"), None)
if tool_use is not None:
    tool_result = search_knowledge_base(tool_use.input["query"])
```

The `None` default and the check after it cover a response with no `tool_use` block. Use `tool_use.id` as the `tool_use_id` when you send results back.